# Review comments on a draft runbook for Claude Code projects

A developer drafted these notes for handling errors in a Claude Code project, the public beta feature (Pro, Max, Ultra, Team, and Enterprise plans) in which Claude runs tasks as parallel sessions called threads.

```
1. "Unable to access your repository": GitHub rejected the clone.
2. "Unable to connect to repository": wait and retry.
3. "Claude's replies aren't getting through": avoid restarting, it kills threads.
4. "Claude is out of date on your device": refresh the page.
5. "Couldn't show the setup proposal": recreate the project.
```

**Line 1** lists one cause of three. The clone also fails when the repository isn't found under the name the project has, or when the requested starting branch doesn't exist.

**Line 2** should be split. With "Claude couldn't reach GitHub to fetch your repository", wait a moment and ask Claude in the project conversation to start a new thread for the same work. With "Claude couldn't access your repository or environment", confirm in **Project settings > Environment** that your GitHub account has push access and that the environment still exists, then retry.

**Line 3** is wrong: threads aren't affected. Click **Restart Claude** on the banner, or **Restart** in the **Restart Claude** row under **Project settings > Advanced**. Claude reconnects, and a reply in progress is lost.

**Line 4** has the wrong fix. The computer chosen to run the thread needs Claude Code v2.1.302 or later. Update Claude Code there, or the desktop app if it connects the folder, and ask Claude to run the task again.

**Line 5** goes too far. The open app is older than the **Setup recommendations** Claude sent, so refresh the page, restart the desktop app, or ask Claude to propose the setup again.